**Best way to hook our lab server up to Claude Science?**

Use remote control, the recommended way to connect a server, lab machine, or cluster. You run one command on the machine, which connects it to Claude Science over HTTPS. Code then runs in a sandbox that limits which files and sites it can reach. The machine can be a Linux machine, an Apple silicon Mac, or a Windows PC with WSL.

To get the command, go to claude.ai/science and select **Add compute** under **Remote compute**.

The alternative is SSH from the Claude desktop app, meant for cases where a firewall blocks remote control or you already use SSH. Over SSH, Claude runs shell commands as you, without a sandbox.